**Skills synced from claude.ai, hardened in Claude Code 2.1.228**

Skills synced from claude.ai were hardened in Claude Code 2.1.228, released August 11, 2026. Three restrictions were applied to them. They stopped shadowing local commands and MCP prompts. Their descriptions were sanitized and labeled. On your machine, their bodies no longer ran `!` commands or expanded `@` files. These rules concern skills that reach Claude Code by syncing from claude.ai.